Last year, a freelance developer named Wen built voice agents for several clients on different platforms. He now wants to move them to ThunderPhone, a voice AI platform for phone agents that answer and place real calls, and he dreads recreating each agent by hand.

The ThunderPhone connector, which gives Claude access to a ThunderPhone workspace, can import existing agents. ThunderPhone's listing in the Claude marketplace names four services to import from: Vapi, Retell, ElevenLabs and Bland. Wen's first step is to check where each client's agent lives. For an agent on Vapi, Retell, ElevenLabs or Bland, he can ask Claude to import it into ThunderPhone. For an agent hosted elsewhere, the listing names no import route, though the connector can also create an agent from a plain-language description.